An IT administrator at a hospital software team closes out a departing contractor's access on Friday afternoon. She removes his seat from the company's Claude Enterprise organization, ticks the item off her checklist, and assumes his Claude Code conversations went away with it.

They didn't. Removing a developer's seat or account deletes nothing on that developer's computer. Claude Code (local mode), meaning sessions in the terminal or in the Code tab of Claude Desktop, stores session data on the machine itself, including transcripts in `~/.claude/projects/` and prompt history in `~/.claude/history.jsonl`. That data stays after offboarding.

In an organization set up for HIPAA, securing and deleting this local data is the organization's responsibility. Her checklist therefore needs a separate step for the laptop: to remove all of the session data, she can wipe it with the organization's device management tool.